**`speed: "fast"` on a server-side fallback entry**

Setting `speed: "fast"` on a fallback entry in Claude API server-side fallback makes that attempt fast only, with no drop to standard speed. There are two failure cases. If the entry names a model that has no fast mode, the whole request returns a 400 error. If your fast mode limit on that model is 0 or has been reached, you receive the previous refusal, meaning the declined response that triggered the fallback.